**`HookMatcher` for three read tools**

`HookMatcher` from the Claude Agent SDK for Python pairs a tool matcher with hook callbacks. In the Claude Cookbook's scheduled repository reviewer, it appears under the `PreToolUse` key of the `hooks` option in `ClaudeAgentOptions`. Its matcher, `"Read|Grep|Glob"`, separates tool names with pipes and so covers all three read tools. The registered callback comes from `deny_reads_outside_repo(repo)`, the recipe's own function, which denies a call whose path resolves outside the reviewed repository.

```python
hooks={
    "PreToolUse": [
        HookMatcher(matcher="Read|Grep|Glob", hooks=[deny_reads_outside_repo(repo)])
    ]
},
```